The toolbar of a project moved from standalone Claude Design (claude.ai/design) to Claude is smaller than before. The project opens one page at a time, with no canvas and no drawing or insert tools. Comment and Ask Claude are the only items in the bottom bar, while Pages, Export and Properties sit at the top. Getting the full canvas and its tools requires converting the page, for example with "Convert to Artboards."